**I subscribed to tool change notifications in my MCP client, so I can delete my polling loop now, right?**

Keep it, but you can run it less often. The efficiency benefit of Model Context Protocol (MCP) notifications is that the server tells your client when an update occurs, which means the client doesn't have to ask as frequently. They cut down on polling without replacing it. In protocol version 2026-07-28, notification delivery is best effort: nothing guarantees that every notification will be sent or received, and transport reconnects are a particular weak spot. A client should therefore still rely on polling, such as repeating its `tools/list` request, to keep results fresh, and treat a `notifications/tools/list_changed` message as the prompt to refresh right away.